**Worked example: a stuck head PR**

This walk-through follows the fictional merge-queue triage reference in Anthropic's On-Call Kit (anthropics/oncall-kit), in which Claude investigates an alert and a human decides on the action. Suppose pull requests (PRs) are piling up in a merge queue.

*Is it a wave or a stall?* The reference begins by comparing `mq.depth` and `mq.merges_per_hour` over the last 6 hours against the previous day, read from whatever tool fills the `{{metrics}}` placeholder. Normal throughput under rising depth would mean an arrival wave. In this case throughput has fallen to near zero, which marks a real stall.

*Is one PR responsible?* A merge queue works through PRs in order, so an unmergeable PR at the head, the first position, holds up everything behind it and resembles a system-wide failure. The check is that PR's own status and the length of time it has held the position. Here it has failed the same required check repeatedly.

*What is proposed?* That pairing matches the stuck-head row of the correlation table. The reference has Claude propose evicting the head PR, and the eviction itself is carried out by a human. Depth should then drain at the usual rate.

*How severe is it?* A fully stalled queue with climbing depth is page-severity per `ONCALL.md`. Elevated wait during a visible merge wave would have gone in the morning log with no page.

*Did the fix work?* The expected resolution window is one queue cycle, about 15 minutes in the example. If depth does not start draining, the head was not the cause, and triage goes back to the first checks with capacity ruled in.